Getting an agent to read a specific page on a self-hosted Claude Managed Agents server sometimes takes two tries. First, put the page's address in a user message sent by your client, since the fetching tool accepts URLs only from certain sources. Second, if that doesn't work, see whether the page forwards visitors to another site, and supply the destination URL if so. The tool in question is `web_fetch`, and the error that signals the first problem is `url_not_in_prior_context`.